The /chronology skill, from the litigation-legal plugin in Anthropic's anthropics/claude-for-legal repository, sets a default for two per-matter files. Events logged in `history.md`, counsel's running log of decisions, updates, procedural milestones and internal strategy notes, stay out of `chronology.md`, the advocacy-facing timeline of facts. Counsel who want history events to appear in the chronology can paste them in. Otherwise the two files remain separate.